**Questions and answers about the Engineering plugin's `standup` skill**

*When is this skill the right choice?*
The `standup` skill belongs to the Engineering plugin in Anthropic's knowledge-work-plugins repository on GitHub. According to its description, it suits someone who is getting ready for daily standup, who wants a summary of yesterday's commits, PRs and ticket moves, who needs work arranged into yesterday/today/blockers, or who has a few rough notes to turn into a shareable update.

*Does it suggest any arguments?*
Yes. Its argument hint is `[yesterday | today | blockers]`, the same three words that name the sections of the output.

*What does the finished update look like?*
It is Markdown under the heading "Standup — [Date]," followed by three sections. Yesterday lists completed items, with a ticket reference if one is available. Today lists planned items with ticket references. Blockers lists each obstacle together with its context and who can help.

*What changes when a project tracker is connected?*
With that connector (a link to the team's ticket tool) available, the skill directs Claude to pull tickets that moved to "in progress" or "done" and to show upcoming sprint items.

*Can it be used with nothing connected?*
It can. The skill's standalone mode always works: the user tells Claude what they worked on, and Claude structures it into a concise, action-oriented update in the yesterday / today / blockers format.